**`~/.claude` on Windows**

`~/.claude` is the notation for the `.claude` folder in your home directory, where Claude Code keeps home-directory files such as the user settings file. On Windows, that notation means `%USERPROFILE%\.claude`. The user settings file written as `~/.claude/settings.json`, which applies to you in every project on the machine, is therefore the `settings.json` file inside `%USERPROFILE%\.claude` on a Windows computer.